**Query parameters of List Users (Claude API)**

List Users, the Claude API endpoint `GET /v1/organizations/users` that returns an organization's members, accepts five query parameters: `after_id`, `before_id`, `email`, `limit` and `roles[]`. Every one of them is optional. The first two are pagination cursors that take an object ID, `email` filters by a user's email address, `limit` sets how many items a page holds, and `roles[]` filters by organization role.